**Laying out the configuration grid**

The configuration grid for a Claude latency sweep crosses three lists. The first holds every current-generation model the account can call, both above and below the model in use. The second holds each effort level that a given model accepts, and the third the thinking settings it accepts: on, off, and up-front thinking off. The Models Overview, Effort Parameter and Thinking documentation supply these values. An older model enters only if the project runs one now or the user asks for it. All other levers keep their baseline settings.